A paralegal at a growing restaurant group can locate only six old employment files, scattered across different folders, and asks whether that is enough to set up Anthropic's employment-legal plugin from the claude-for-legal repository.

The cold-start-interview skill will accept them, with a warning attached. It asks for a mix of recent employment documents: termination memos, offer letters, severance agreements, PIPs and accommodation requests. Ten is described as a good floor and twenty as giving a much clearer picture. For a user with an HRIS (an HR system such as Workday) or good document visibility, Claude aims for 10-20 documents across those types.

With poor visibility, meaning scattered folders and no system, Claude takes whatever can be pulled. Every section of the practice profile, the configuration that setup writes, that was built from fewer than 10 documents gets this flag:

```
[LIMITED DATA — N documents reviewed]
```